**Splitting a vulnerability hunt across a large codebase**

*Q: I'm new to the Claude Agent SDK. My project has lots of places where outside input comes in. Should one big agent run cover all of them, or is there a better way to divide the work?*

A: Divide it by entry point. For scaling to a real repository, the Claude Cookbook's vulnerability detection agent tutorial (April 22, 2026) suggests spawning a separate `query()` call for each entry point in your threat model and running the calls with `asyncio.gather`. In the Python SDK, `query()` is the stateless one-shot call. The threat model is the `THREAT_MODEL.md` file the pipeline's first stage writes.

```python
import asyncio
from claude_agent_sdk import query

async def hunt(entry_point, options):
    prompt = f"Find memory-safety bugs reachable from {entry_point}"
    return [m async for m in query(prompt=prompt, options=options)]

async def hunt_all(entry_points, options):
    return await asyncio.gather(*(hunt(e, options) for e in entry_points))
```

Run it only on code you're authorized to assess.